The chief operating officer of a mid-sized professional services firm is wondering whether an AI assistant given to every employee would actually get used, or sit idle after the launch week. One data point comes from Quantium, the Australian-headquartered AI and data analytics company. In a Q&A with Anthropic, Justin Spratt, Executive, AI Partnerships at Quantium, said: "We've rolled Claude Enterprise out to all our 1,200 employees, with 91% weekly usage." Anthropic's customer page puts the count at 1,200+ Claude Enterprise users across Quantium, with 91% weekly usage across its global workforce. Spratt said that level of adoption isn't an accident, and attributed it to leadership using the tools themselves, with the rest of the organization following.